**Which response field explains a cache write charge on a fallback retry?**

*I'm building a cost dashboard for Claude API traffic. Some retries that carried a fallback credit token succeeded and still show cache writes, and I want to label each one with a cause.*

Log `usage.fallback_credit.status` from the retry's response. In the fallback credit beta, the token comes with a refusal and is redeemed on the retry to a fallback model, and two statuses account for the charge you're seeing.

- `not_applied`: a check failed, and `reason` names it. A corrected retry can often still redeem within 5 minutes.
- `redeemed`: the credit was applied, but it covers only the part that the first model read from its cache.

So a `redeemed` row with remaining cache writes can be correct.